**If I cancel Claude Max, can I spend my leftover credits or get them back?**

*I'm planning to cancel but still have a usage credit balance. I assumed I'd either be refunded or could keep using it on a free account.*

Neither happens. Canceling a paid Claude subscription (Pro, Max, or Ultra) doesn't trigger a refund of usage credits, the prepaid balance that covers usage beyond your plan's limits. The balance isn't removed on cancellation; it remains on your account. You just can't spend it without an active paid plan. Keep the expiration rule in mind while the balance sits there: credits bought on or after December 7, 2026 generally expire 12 months after purchase, though dates differ in certain jurisdictions.